**Lawyer and non-lawyer output compared: uncertain dates in use-case-triage**

The `use-case-triage` skill in the ai-governance-legal plugin of Anthropic's claude-for-legal repository tags regulatory citations by how much checking they need. Two tags signal uncertainty. `[verify]` marks model-knowledge citations that are real but need checking, including effective dates, thresholds, standards, regulator guidance, post-2023 amendments and specific delegated or implementing acts. `[verify-pinpoint]` marks article numbers, annex references, subsection letters and paragraph numbers, which carry the highest fabrication risk and always call for a primary source. For the EU AI Act, whose article numbers shifted during consolidation, that source is the Official Journal text.

How an uncertain date reaches the reader depends on the Role recorded under `## Who's using this` in the practice profile.

| | Lawyer role | Non-lawyer role |
|---|---|---|
| Uncertain effective date, phase-in, threshold or deadline | Stated inline with `[verify]` | Replaced with "effective date: confirm with counsel" or "threshold: confirm with counsel" |
| Closing confirm-list | Not the treatment used | Final section collecting every uncertain assertion |

The non-lawyer's final section is titled "Things I'm not certain about — ask your attorney to confirm before relying on this:". Each item states what Claude said, what is uncertain and why it matters. The skill explains the difference this way: to someone who does not know what the tag means, a `[verify]` tag on "effective February 1, 2026" reads simply as "effective February 1, 2026".

Citations from outside model knowledge keep their own source tags: `[registry]` for the use case registry; `[Westlaw]`, `[EUR-Lex]`, `[regulator site]` or the MCP tool name for a connected legal research tool; `[web search — verify]` for web search; and `[user provided]` for citations the user supplied.